**Starting a brand-new Go project on the Claude API this week. Which part of the client handles file uploads, and is there an opt-in flag I must switch on first?**

Use `client.Files`, and there is nothing to opt into. The Files API, which stores uploaded files so that message requests can reference them by ID, is out of beta, so your requests carry no beta header. The one condition is the SDK version: calling `client.Files` this way needs Claude API Go SDK 1.65.0 or later, so check the version your project pulls in. If you come across older samples that send `files-api-2025-04-14`, that is the header from the beta period, and new code leaves it out.